Before an application relies on the output of a data-cleaning script that Claude ran, it should confirm that the script worked. With the Claude API's code execution tool, which runs code in an isolated container on Anthropic's infrastructure, the response mixes Claude's explanations with tool result blocks. Find the block of type `bash_code_execution_tool_result`, which holds the execution output, and read its `return_code` to learn whether the run succeeded or failed.